The `data_refreshed_at` value sets the cutoff for a rate calculation with Anthropic's Usage and Cost Analytics API. Both `GET /v1/organizations/analytics/cost` and `GET /v1/organizations/analytics/usage` return one. When cost is divided by usage to obtain Claude API per-token rates, whichever of the two is earlier is the latest value that `ending_at` may take:

```
ending_at <= earlier of (/cost data_refreshed_at, /usage data_refreshed_at)
```

The range has a second constraint as well. Its start, `starting_at`, and its end, `ending_at`, each fall on a UTC midnight.